**Does the requester hear about it when I deny their spend limit increase?**

*"I'd prefer to tell people myself that their increase isn't happening. Does Claude send them anything automatically?"*

Yes, by default it does. When you deny a spend limit increase request through the Claude API's beta organization endpoint, POST `/v1/organizations/spend_limit_increase_requests/{spend_limit_increase_request_id}/deny`, Anthropic sends the requester an email. To stop that email, set `suppress_notification`, an optional boolean, in the request body:

```json
{"suppress_notification": true}
```

No other body parameter exists for this endpoint. If you send an empty body, `{}`, the denial goes through with `suppress_notification` unset and the requester gets the email.